**Q: One of our older agents still lists a domain that our new server-wide allowlist leaves out. OK to keep starting sessions with it and clean it up later? (Self-hosted Claude Managed Agents.)**

Do the cleanup first. When an existing agent conflicts with the server-wide web tool limits, update it before you start sessions with it. Here, the agent's own web search and web fetch restrictions name a domain that `web_tools.allowed_domains` doesn't allow, so bring the agent's list in line with the server's.

The same advice covers conflicts with the other server-wide limits, `web_tools.blocked_domains` and `web_tools.max_content_tokens`. The server refuses to save an agent that conflicts with these limits, so your updated version has to fit within them to be saved.